**Grid-wide pairing and direct messages**

The Grid-wide pairing, made with the code beginning `enterprise_`, is the only Claude Tag pairing that covers direct messages from every workspace in a Slack Enterprise Grid. The reason is how one-to-one DMs are handled: Claude answers according to the pairing of the sender's home workspace. A pairing made with a `workspace_` code links a single workspace, so it cannot give that Grid-wide DM coverage.